**Q: Just tell me the one best chunking strategy so I can set it once and move on.**

No single strategy is best, because the choice for a RAG (Retrieval Augmented Generation) system depends on your specific use case. Chunking, the step that breaks documents into retrievable pieces, is also often iterative. The Claude Academy course "Claude with Amazon Bedrock" recommends starting with a simple approach, testing it with your own documents and use cases, and then refining it based on the quality of the results your RAG system returns.

For a first pick, match the method to the material. Character-based chunking works with any document type, sentence-based chunking balances context and meaning for prose, and section-based chunking gives excellent results on structured documents.